`disabled` is the value of `type`, inside the Messages API `thinking` field, that switches off thinking for a request. Thinking is the reasoning Claude does before it answers, and the Messages API has it on by default. The request setting looks like this:

```text
thinking: {"type": "disabled"}
```

Only models that accept the `disabled` value honor it, and just a few Claude models let thinking be turned off. Lowering effort, the control over how many tokens Claude spends on a response, is the better first step.